Swapping in next semester's classes, changing a bar jurisdiction or exam date, and switching the default between drill-me and explain-to-me are the edits students make most often after setup, as Anthropic's law-student plugin tells it. A quick change can be made directly in the config file. A complete re-interview uses `/law-student:cold-start-interview --redo`, while `/law-student:cold-start-interview --check-integrations` re-checks which tools are connected. These options are listed in the closing note of the `cold-start-interview` skill in the claude-for-legal repository.